Mechanics at an auto-repair chain watch a job write-up stream onto a tablet from the Claude API. Sometimes it halts after two paragraphs, and the app saves the fragment to the work order as "partial." Other times nothing appears at all.

Both symptoms fit a refusal, marked by `stop_reason: "refusal"`. Timing decides what `content` holds. A refusal before any output leaves it empty. A refusal partway through leaves the blocks produced up to that point, which are incomplete and should be discarded. Neither case has anything to save.

In a stream, `stop_reason` and `stop_details` arrive in the `delta` of the `message_delta` event. The app should hold off writing to the work order until it reads that event, and clear the tablet if the value is `refusal`. The refused request counts against rate limits in both cases, including the empty one.